**Secret substitution needs Anthropic's egress**

Swapping a placeholder for a real secret as a request leaves the sandbox is how one kind of vault credential works in Claude Managed Agents (beta). The swap takes place at egress, not inside the sandbox, and it depends on Anthropic managing that egress. For this reason the feature is not supported with self-hosted sandboxes, where your worker runs the file and bash tools. The credential type affected is `environment_variable`.